# Troubleshooting: A Design System Is Missing in Claude Desktop on 3P

**Symptom.** In Claude Desktop on 3P (third-party mode), users do not see the organization's design system in Design or Slides, or new decks ignore it. A design system is the captured set of colors, fonts, and components that Claude applies to new decks and designs.

**Are the parent features on?** Both `artifactsDesignSystemPlugins` and `artifactsDesignSystemsEnabled` do nothing until Artifacts is on together with Design, Slides, or both.

**Is `artifactsDesignSystemsEnabled` off?** This boolean ("Allow design systems", since version 19.9903.0) blocks users from adding or picking a design system when it is off. The organization's default stops applying, and so does a user's own. Off and unset differ: while the key is unset, a plugin named in `artifactsDesignSystemPlugins` stays available.

**Does an older conversation still use the design system?** That is expected with the key off. Nothing is deleted, and a conversation keeps the design system that it already uses.

**Is the entry written correctly?** `artifactsDesignSystemPlugins` ("Design systems", since version 5.11492.0) takes an array of strings in the form `name@marketplace`. If the wrong system is the default, check the order, because the default is the first entry.

**Is the marketplace pinned?** A listed plugin is offered only when its marketplace has been added to Plugin marketplaces and pinned. The `ref` of a Git marketplace has to be a full commit SHA. A `url` marketplace has to have `manifestSha256` and the archive's `sha256` in its `marketplace.json`, except where the origin of your gateway or bootstrap server serves it.

**Is the plugin stored elsewhere?** One that is kept in another repository is never offered, whatever the list says.